**I'll save the Sentry connector now and choose channels afterward, right?**

*My plan is to connect Sentry in Claude Tag first, then switch it on for just our incident channel. I figured it starts off everywhere.*

It starts on, not off. In Claude Tag, the first credential you add for a service such as Sentry from the Claude's connectors tab is active in every workspace and channel as soon as you save it. If you want it limited, for example to your incident channel, work out that narrower reach before you click **Connect**. Check Claude Tag's guidance on where a new connector applies while the form is still unsaved.